# Evidence and citation in the asset-comps competitive map

The synthesis phase of asset-comps, a workflow in Anthropic's anthropics/life-sciences repository, produces a map of the drugs competing with a subject asset. Its rules limit what the map may claim from trial data and how each claim is supported.

Every efficacy and safety figure travels with its context: the trial, the population, the line of therapy and the comparator. A statement that one drug outperforms another is allowed only when a head-to-head trial supports it. Where the numbers come from separate trials, the map says so, names the differences that matter and declines to rank the drugs on them. The differences the workflow lists are population, prior therapy, endpoint definition and length of follow-up. The words "ahead of" and "behind" the subject asset therefore describe development timing, never efficacy or safety.

Citations are inline markdown links:

```markdown
[claim text](source_url)
```

Claude is told to pull `source_url` directly from the research findings and not to fabricate URLs. Key claims, namely efficacy numbers, safety warnings and approval dates, carry links. Licensed data is handled differently: it is cited by number in the Sources list, and the text states that the figure is licensed data.

Two further rules separate fact from everything else. A finding that has no supporting citation is either left out or stated under Gaps, the map's list of what couldn't be found or verified, as unverified. It is not presented as fact. Launch timing and other projections are labelled as estimates, together with what they rest on, because only stated dates are treated as facts.